**Recognizing a successful Claude Tag domain rule creation**

An HTTP 200 status means that a POST to `/v1/organizations/claude_tag/bundles/{bundle_id}/domains` in the Claude API (beta) created the network rule. The body identifies the rule with `id` and its Bundle with `bundle_id`, describes it with `action` and `match`, and adds `created_at`, `updated_at` and `read_only`. After a timeout or a 5xx, the request can be sent again, and a 409 then shows that the rule was stored. The remaining field, `type`, names the object: `"bundle_domain"`.